A Claude Tag admin is a member of an Enterprise-plan Claude organization whose custom role includes the **Claude Tag Admin** permission, and bundle management is part of what that permission covers. The admin can create bundles and edit them, including their credentials, domain entries, repository grants, and plugins. The admin can also attach a bundle to the whole organization, to a Slack workspace, or to a single channel.